While tidying a compose file for a school timetable assistant, a developer spots one container pointing at `localhost:8080` even though the process listening on 8080 lives in a different container. It looks like a bug, and he is tempted to delete the unusual network line.

That line is what makes the address work. In the Docker Compose deployment of MCP tunnels for Claude Platform (research preview), the `cloudflared` service shares the network namespace of the `mcp-proxy` service:

```yaml
cloudflared:
  command: tunnel --no-autoupdate run --url http://localhost:8080
  environment:
    - TUNNEL_TOKEN
  network_mode: "service:mcp-proxy"
```

Because of `network_mode: "service:mcp-proxy"`, `localhost:8080` inside `cloudflared` reaches the proxy. The service also reads the tunnel token from the `TUNNEL_TOKEN` environment variable. In the programmatic-access flow, he sets it with `export TUNNEL_TOKEN=$(sudo cat data/tunnel-token)` before running `docker compose up -d`.